**If the Claude Security plugin's patch reviewer spots some older, unrelated bug while checking a fix, that counts against the patch, doesn't it?**

No. The patch review brief in the Claude Security plugin for Claude Code says that a pre-existing weakness unrelated to the finding being patched "is a matter for a scan, not an objection to this patch." The review concerns paths that the change opens and routes by which the finding's own exploit stays reachable. A weakness that existed before the change and has nothing to do with the finding falls outside that, and belongs to a scan. It is not hidden, though: if the reviewer's reply tells of such an attack path, the path gets a numbered line with the kind `set_aside`.